Enginy is a plugin listed in the Claude marketplace at claude.com/marketplace/plugins/enginy. Its listing describes three main jobs in business-to-business (B2B) outreach. The plugin finds B2B prospects using hiring signals, it enriches contacts, and it lets the user preview personalized campaigns. These capabilities are stated in the plugin's own marketplace listing, which offers an "Add to Claude" link.